**Q: Why does the claude-agent-sdk-demos docx skill care so much about how little text gets marked up in a tracked change?**

The skill sets out a principle called "Minimal, Precise Edits", which tells Claude to mark only the text that actually changes when implementing tracked changes in a Word document. It gives two reasons: repeating unchanged text makes edits harder to review, and it appears unprofessional. To follow the principle, Claude breaks each replacement into four parts: [unchanged text] + [deletion] + [insertion] + [unchanged text]. In the skill's example, turning "The term is 30 days." into "The term is 60 days." leaves "The term is " untouched, deletes "30", inserts "60", and leaves " days." untouched.